Marcus is writing an onboarding note for two new hires who will maintain DevExpress reports with Claude's help. He wants to list exactly which pieces they get, so that each person knows what to look for.

The Dx Reporting plugin in the Claude marketplace includes six skills. Four are tied to an application framework: devexpress-reports-aspnetcore, devexpress-reports-blazor, devexpress-reports-winforms and devexpress-reports-wpf. The fifth, devexpress-reports-core, is for building reports in code with the XtraReports runtime API. The sixth, devexpress-visual-studio-rider-report-design, is for layout code in Visual Studio and JetBrains Rider. The plugin also has one agent, DevExpress Report Designer Expert, which creates and modifies XtraReport layouts in those two IDEs. Marcus can point the web hire to the ASP.NET Core and Blazor skills and the desktop hire to the WinForms and WPF skills.